**Supported models for client-side refusal fallback, by family**

Client-side refusal fallback (beta), the Claude SDK middleware that retries responses with `stop_reason: "refusal"` on another model, supports these models:

| Family | Model IDs |
| --- | --- |
| Opus | `claude-opus-5`, `claude-opus-5-5`, `claude-opus-5-6` |
| Sonnet | `claude-sonnet-5-5`, `claude-sonnet-5-6` |
| Haiku | `claude-haiku-5-5` |
| Fable | `claude-fable-5`, `claude-fable-5-1`, `claude-fable-5-2` |
| Mythos | `claude-mythos-5`, `claude-mythos-5-1`, `claude-mythos-5-2` |